**Kubernetes and Docker Compose side by side: storage and sandbox lifetime**

Self-hosted Claude Managed Agents can run its sandboxes, the environments where agents work on files, on either platform. Each session has a volume that holds its files. The platforms differ in how that volume is managed and in how fast a replacement sandbox appears.

| Question | Kubernetes | Docker Compose |
| --- | --- | --- |
| How long may a sandbox run? | About 1 hour | About 1 hour |
| Can a setting extend that? | No | No |
| How soon does the replacement usually start? | Within about 6 minutes | Within about 2 minutes |
| Is the client told about the switch? | No event | No event |
| When does an idle session's volume go? | After an idle limit that you set | 7 days after the last turn by default, if no tool call is waiting |

The hour applies even in the middle of a turn, which then continues in the new sandbox. On Kubernetes, the other thing that bounds a volume's life is the end of its session.

Docker Compose adds two operational concerns. First, a session can continue after its volume has been removed. It then gets fresh clones of its repositories and none of its other files. Second, session volumes have no size cap and share a disk with the database, which stops if they fill it. Watch that disk, free space when it runs low, and use `docker system df -v` to see what each volume occupies. The command `docker volume prune --all` must never be run on the Docker host, because it destroys the files of live sessions resting between turns.